**Decision guide: which Abo Fles command fits the moment**

Abo Fles is a Claude marketplace plugin that assigns a model and effort level to each subagent. Its listing describes several slash commands, and four of them suit different situations.

**The number of agents on a task needs checking or limiting.** Use `/agents`, the agent gate. Pick auto to have the count sized by tier, or give a number N for this task. The remaining options are off and ask again. The same command can simply show the setting.

**It is unclear what comes next.** Use `/guide`. The reply is a single prioritised line built from the ledger, the memo and the context size. It can concern an open FAIL, an unasked question, owner decisions and open items, escalation, old saved items or background agents, among other things.

**A record of each agent is wanted.** Use `/history`, the text form of the pane's Agents card. Every agent of this session gets a line with its time, side (its role, such as Verify), status, confidence, model and effort, tokens, dollars and savings, and there is a totals line as well.

**The session is about to be archived.** Use `/close`. This close check writes Now and memory and runs the evidence inventory, `memo.py close-check`. The close agent, `abofles-close`, then judges each `Close:` rule, and it judges every decision or standing rule said in chat against the memo.